To have an AI agent turn a Figma design into code, a user has to indicate which part of the design is meant. Either a frame selected in Figma or a node URL serves that purpose. This feature, titled "Generate code from selected frames or nodes," belongs to the Figma MCP server, the Figma connector available for Claude in the Claude marketplace.